Section 8 of the GNU General Public License v3.0, titled "Termination," gives a violator a route back to a permanent license after a first notice. The copyright holder must have notified the violator by some reasonable means, the notice must be the first that the violator has received from that holder about a violation of the License for any work, and the violation must be cured prior to 30 days after the notice was received. When all three conditions hold, the license from that particular holder is reinstated permanently. The anthropics/skills repository reproduces this text in THIRD_PARTY_NOTICES.md for FFmpeg 7.0.2.